**Q: Customer support was under 1% of Claude Cowork sessions in Anthropic's study, and meeting-related work was also tiny. Right?**

That matches Anthropic's figures. In its sample of Claude Cowork sessions from May 11–31, 2026, published as "How people are using Claude Cowork," customer support accounted for 0.8% of sampled sessions. The category called meeting and conversation intelligence was somewhat larger at 1.8%. Both sat far below the leading category, business process and operations, which took 33.4%. Keep in mind that these are shares of a sample and not absolute volumes, and that each category describes the kind of work done in a session, not the role of the person who did it.